Microsoft Foundry is among the cloud platforms that the Anthropic TypeScript SDK supports, and like the others it has a package and a client of its own. A TypeScript or JavaScript application whose Claude access runs through Foundry adds the platform dependency first:

```bash
npm install @anthropic-ai/foundry-sdk
```

With that in place, the class available for talking to Claude on Foundry is `AnthropicFoundry`.